**OpenCode, Docker Agent, Hermes Agent and OpenClaw: MCP Events modes**

OpenCode, Docker Agent, Hermes Agent and OpenClaw are host applications that each support one delivery mode of the Model Context Protocol (MCP) Events extension, according to the community-maintained Extension Support Matrix. Events lets a client subscribe to upstream events and receive them by poll, push or webhook. OpenCode and Docker Agent support push only. Hermes Agent and OpenClaw support webhook only. Most implementations listed predate SEP-3415 reaching Final and track the draft specification.